**Recipe: adding a low-cost reader beside `self`**

Use this when a Claude Managed Agents (beta) coordinator already delegates to copies of itself and those copies mostly read. Searching, reading and extracting burn input tokens without needing much hard reasoning, so that work belongs on a cheaper model while the coordinator keeps planning, checking and synthesis.

1. **Pick a smaller current-generation model.** Claude Haiku 5.5 fits routine reading. Claude Sonnet 5.6 is the choice when the worker must exercise more judgment.
2. **Create a separate agent** with a narrow `system` prompt and only the tools the job needs.
3. **List it in the coordinator's roster** alongside `{"type": "self"}`.
4. **Enable web tools by name** on any agent that has to search or fetch pages.

In the Python SDK, with `client` as the SDK client:

```python
worker = client.beta.agents.create(
    name="Web researcher",
    description="Fast, low-cost, read-only researcher for one well-scoped question.",
    model="claude-haiku-5-5",
    system="Answer exactly the question you are given. Report concise findings with a source URL or file path for every claim.",
    tools=[{
        "type": "agent_toolset_20260401",
        "default_config": {"enabled": False, "permission_policy": {"type": "auto"}},
        "configs": [{"name": n, "enabled": True} for n in ("read", "glob", "grep", "web_fetch", "web_search")],
    }],
)

lead = client.beta.agents.create(
    name="Research lead",
    model="claude-opus-5-6",
    system="Plan the work. Delegate each independent, reading-heavy question to Web researcher. When there are more questions than a few spawns can cover, start a workflow run that gives each to Web researcher. Keep verification and the final synthesis for yourself.",
    tools=[{"type": "agent_toolset_20260401",
            "default_config": {"permission_policy": {"type": "auto"}},
            "configs": [{"name": n, "enabled": True} for n in ("web_fetch", "web_search")]}],
    multiagent={"type": "multiagent_20261001",
                "subagents": {"type": "enabled", "predefined_agents": [worker.id, {"type": "self"}],
                              "inline_agents": {"type": "disabled"}},
                "workflows": {"type": "enabled", "predefined_agents": [worker.id],
                              "inline_agents": {"type": "disabled"}}},
)
```

The worker's toolset starts with `"enabled": False` and switches on five read-only tools. The lead turns on `web_fetch` and `web_search` in its own `configs` so that it can verify sources itself. Listing `worker.id` under `workflows` as well sends reading to the cheaper agent during workflow runs.